**Do I need to resend operator instructions on every turn?**

*I inject some rules into a Claude Managed Agents session partway through. To be safe, I've been repeating them before each user message, since I believed they wear off after one reply.*

You can stop repeating them if you send them as a `system.message` event. That event gives the agent privileged system-level context, and the context holds for the turn it accompanies and for all subsequent turns. It does not expire after a single reply.

There is one precondition. The event works only on models that support mid-conversation system messages. When the agent's primary model lacks that support, the API rejects the event with a `model_does_not_support_mid_conversation_system` validation error. Managed Agents itself is in beta, under the `managed-agents-2026-04-01` header.